The Feature Development Plugin (feature-dev) is an Anthropic plugin for Claude Code, kept in the claude-plugins-official repository, that guides feature work through a 7-phase workflow started with `/feature-dev`. Its README recommends it in four situations: a new feature that touches multiple files, a feature that requires architectural decisions, a complex integration with existing code, and a feature whose requirements are somewhat unclear.